**Decision guide: when to enter a tax or VAT ID for a Claude Console organization**

A Claude Console organization accepts a tax ID or VAT (value-added tax) ID through either of two routes: the sign-up form, where the option is available for some locations, or the organization's settings after creation. Which route fits depends on where you are in the process.

| Your situation | Route to take |
|---|---|
| You are signing up, the ID field is shown, and you have the ID | Enter it in the sign-up form |
| You are signing up, the ID field is shown, and you don't have the ID yet | Leave the optional field empty and add the ID after creation |
| The organization exists and has no ID | Add it on the Organization page |
| The organization exists and its ID needs changing | Modify it on the Organization page |

Sign-up doesn't force the choice. The tax or VAT ID field in that form is optional, and an ID can be both added and updated later.

Whenever the table points to the later route, the procedure is the same for a first entry and for a correction. Log in to your API Console account (the Claude Console) and open the Organization page at platform.claude.com/settings/organization. Enter the tax or VAT ID, or modify the one that is there. Finish by clicking "Save changes", which is the last step of the update.